The Claude Academy course "Claude on Google Cloud" is split into eight topic modules. In order, they are Accessing Claude with the API, Prompt evaluation, Prompt engineering techniques, Tool use with Claude, Retrieval Augmented Generation, Features of Claude, Model Context Protocol, and Agents and workflows. A Final assessment comes after the eighth module.